To tell the Claude API which telemetry destination to delete, put that destination's ID at the end of the request URL. These IDs begin with `tdst_` and are passed as strings. On the Delete a Telemetry Destination endpoint, `DELETE /v1/organizations/telemetry_destinations/{destination_id}`, this value is the path parameter named `destination_id`, and the endpoint has no other path parameter.